A piano teacher reviewing her Orla books with Claude spots a sheet music purchase with the shop's name misspelled. While she is at it, she would like the amount rounded to a tidier figure and the date shifted into the previous month so that her totals line up.

Only part of that can be done. The Orla connector for Claude can correct the category, payee or note on a transaction, so the misspelled shop name is fixable. The amount and the date will stay as they are. In Orla, a transaction's amount, date and account are never editable by anyone, which means the limit applies to the teacher herself as much as to Claude. Orla gives its reasoning in a single line: "an amount is what actually moved."